**Cookbook recipe: a reusable keep-tail function for the Anthropic Python SDK**

*Goal.* Shrink a chat history by summarizing its older turns while the newest turns stay verbatim. This is keep-tail compaction, a beta feature of the Claude API.

```python
import anthropic
from anthropic.types.beta import BetaMessageParam

client = anthropic.Anthropic()
SYSTEM = "You help design a recipe app's data model. Keep answers short."
KEEP_TURNS = 2

def compact_older(history: list[BetaMessageParam]) -> list[BetaMessageParam]:
    split = -2 * KEEP_TURNS
    older, recent = history[:split], history[split:]
    summary = client.beta.messages.create(
        model="claude-opus-5-6",
        max_tokens=16000,
        system=SYSTEM,
        betas=["compact-2026-09-04"],
        messages=older,
        compaction={"type": "summarize"},
    )
    if summary.stop_reason == "compaction":
        return [{"role": "assistant", "content": summary.content}, *recent]
    return history
```

*How it works.* A turn consists of two messages, a `user` message and the assistant's reply, so the slice index is twice `KEEP_TURNS`. A value of 2 sets aside the final four messages, and in a history of such pairs `recent` opens with a `user` message. The argument `compaction={"type": "summarize"}` is what makes this call a compaction request, and only `older` travels with it. The history is rebuilt when `stop_reason` equals `"compaction"`. For any other value, the function hands back the list it received.

*Calling it.* Run the function after a reply has been stored, and only once the conversation has more than `KEEP_TURNS` turns, so that `older` has content. Store each reply whole:

```python
history.append({"role": "assistant", "content": response.content})
```

In Anthropic's example, the ordinary chat calls use the same `SYSTEM` prompt and the same model, `claude-opus-5-6`, with `max_tokens=8192` instead of the 16000 given to the compaction call. Pass `betas=["compact-2026-09-04"]` on the request that continues after the summary block too, because both requests need the header.